**Why would a Ruby project still carry beta plumbing for Claude file uploads? I'm cleaning up dead configuration and want to know whether it can go.**

It can go once the project runs version 1.64.0 or later of the Anthropic Ruby SDK. The Claude Files API, which stores files that requests then reference by ID, is out of beta. From that SDK version onward you call it through `client.files` and attach no beta header. The leftover you are most likely to find is `files-api-2025-04-14`, the header that beta-era code depended on, and code written that way can be migrated off it. Check the SDK version before deleting anything: header-free access through `client.files` requires 1.64.0 or newer, so upgrade first if the project is behind.